**The two Claude services sold by Google Cloud**

Claude Models on Google Cloud (Google managed) is one of two Claude services that Google Cloud sells. On it, Google operates the Claude models as part of Google Cloud's Agent Platform, which was formerly called Vertex AI. The second is the Anthropic managed service, where Anthropic operates the Claude API. The two are set up differently, so steps written for one should not be followed for the other.